`portfolio.yaml` is the IP portfolio register kept by the `/ip-legal:portfolio` skill, part of the IP Counsel plugin (`ip-legal`) in Anthropic's claude-for-legal GitHub repository. Its full path is `~/.claude/plugins/config/claude-for-legal/ip-legal/portfolio.yaml`. The comment header at the top of the file warns that computed deadlines are reference only:

```yaml
# IP Portfolio Register
# Generated: [date]
# Last updated: [date]
# Disclaimer: computed deadlines are reference only — confirm with USPTO/WIPO/
# relevant registry or the IP management system of record before acting.
```